**Q: Our support agent on the Claude API usually finishes in three or four short text calls. Is it worth adding message threads?**

Probably not for that workload. A message thread (beta, flag `message-threads-2026-08-12`) keeps the conversation on the server so later calls don't upload it again, which means its benefit depends on how much payload there is to skip. A few calls of plain text leave little for a thread to save. The Claude Cookbook recommends a thread for any long or heavy multi-turn conversation, such as one that accumulates images, documents, or hundreds of tool results. If your agent later starts handling scanned pages or much longer sessions, it would fit that recommendation.